**Claude Campus Program**

The Claude Campus Program is one of the ways to take a leading part in the Claude Community. Its participants lead student-driven AI initiatives, and Anthropic supports them in doing so. On the Claude Community page it sits beside the Claude Community Ambassador role, which is for people who build and lead the community in their city.